**How do I spot a multi round-trip retry from the HTTP headers?**

`Mcp-Method` and `Mcp-Name` won't tell you. In the Model Context Protocol (MCP) Streamable HTTP transport, revision 2026-07-28, a Multi Round-Trip Request (MRTR) retry carries the same `Mcp-Method` and `Mcp-Name` as the original request. MRTR is the mechanism by which server-to-client interactions (sampling, elicitation, roots) are embedded in results as input requests.

Only the body marks a request as a retry, through the presence of `inputResponses` or `requestState`. Any component that needs to tell a retry from a first attempt therefore has to read the JSON-RPC body and look for one of those two fields.